`/flash/apps/` is the app directory of the Cardputer Buddy bundle on the Cardputer-Adv, as laid out in the `cardputer-buddy` skill of Anthropic's cwc-makers plugin. It holds three files: `claude_buddy.py`, `hello_cardputer.py` and `snake.py`. The first of these, `claude_buddy.py`, is a BLE (Bluetooth Low Energy) client that connects to Claude Desktop's Hardware Buddy.